**Q: We use Claude through Amazon Bedrock, and another team is on Claude Models on Google Cloud (Google managed). Who do we each talk to about Enterprise Frontier Safeguards?**

The two teams go through different channels. For Amazon Bedrock, access to Enterprise Frontier Safeguards (EFS, currently in beta) comes through AWS, so your team starts there.

The team on Claude Models on Google Cloud (Google managed) gets access through your company's Anthropic account team. If your company has no account team, the contact is the Anthropic sales team at https://claude.com/contact-sales. Check that the offering really is the Google managed one, since Claude Models on Google Cloud (Anthropic managed) follows a different route, an application in Anthropic's Verification Portal.